# Storefront and portal compared in the commerce-agents telecom example

ACME Mobile, the fixture-backed carrier demo in Anthropic's anthropics/commerce-agents repository, puts a shopping agent and a merchant agent over one catalog. The storefront compares plans in a matrix, handles upgrade questions from the signed-in account, shows a plan's service facts before it enters the cart, and stages checkout. The portal is the merchant's app.

| | Storefront | Portal |
|---|---|---|
| Start command | `python scripts/run_demo.py telecom` | `python scripts/run_demo.py telecom --merchant` |
| Web port | 3002 | 3102 |
| Registered presentation | `present_plan_comparison`, from `api/plan_matrix.py` | `present_plan_mix`, from `api/plan_mix.py` |
| Config in `api/agent_config.py` | Turns on `enable_disclosures`; keeps the default `domain_rules` on account values | Puts the regulated fee fields in `protected_fields` |
| Fixtures in `data/` | `catalog.json`, `users.json`, `orders.json`, `policies.json`, `memory-seed.json` | `merchant_metrics.json`, `merchant_subscribers.json`, `merchant_inventory.json`, `merchant_campaigns.json`, `merchant_messages.json` |

Either command starts the API on port 8002, and `--all` runs both web apps over one API.

The two presentations draw on different inputs. Every cell of `present_plan_comparison` is filled from products the session has seen, plus the subscriber's plan and usage. `present_plan_mix` is built from `plan_mix_rows`.

Among the portal fixtures, `merchant_metrics.json` holds daily base motion, `merchant_subscribers.json` holds the weekly series per plan, the rate card and cohorts, and `merchant_inventory.json` holds device stock. The surfaces share their session handling through the `demo_common/` host code, where a session id stands for a demo profile or the one merchant.